**Worked Example: One Client Meeting with the Orion Plugin for Claude**

This example follows an advisor through one client meeting using the Orion plugin for Claude, which connects Claude to Orion Connect (Orion's portfolio accounting solution) and Redtail (Orion's CRM). The outcomes are those that Orion describes in its marketplace listing.

**Before the meeting.** The advisor asks Claude for a client update. Four kinds of information are pulled together in response:

- performance
- holdings
- recent activity
- relationship history

The result takes the form of a meeting agenda with proposed talking points. Orion says that this material is "grounded in the same data your firm already trusts."

**During the meeting.** The advisor talks with the client and takes notes.

**After the meeting.** The advisor gives those notes to Claude, and the plugin turns them into a clean summary. Action items are clearly identified in it, along with their owners and the next steps. Orion's stated purpose for this step is that "nothing is lost between the conversation and the CRM."

**Access throughout.** According to Orion, the plugin respects the permissions that the user already has in Orion and in Redtail.

The advisor in this example makes two requests and receives two documents: an agenda with talking points ahead of the meeting, and a summary of action items, owners and next steps once it is over.